**Q: Am I right that a fallback attempt always copies the original request's speed? I'm asking about server-side fallback, entries with only a model name.**

A: It copies it conditionally. In server-side fallback, where the Claude API itself tries another model after a refusal, an entry with no `speed` runs fast only when three things are true together:

1. The request sets `speed: "fast"`.
2. You have fast mode on the fallback model.
3. That model's fast mode rate limit hasn't been reached.

When all three hold, the attempt also gets billed at fast speed. When any one fails, it runs at standard speed. The same entry can therefore run fast on one request and standard on the next as the limit fills. Put a `speed` on the entry to override this.